Enterprise Frontier Safeguards is in beta, as is the Safety Cases API that lets an organization's tools list, read, and respond to Safety Cases. Customers get Enterprise Frontier Safeguards under their agreement with Anthropic. Examples of such an agreement are the Internal use only terms, the Commercial Terms of Service (https://www.anthropic.com/legal/commercial-terms), and the Service Specific Terms (https://www.anthropic.com/legal/service-specific-terms).